To build features one after another headlessly and have each reviewed, a script can check the contract file for `"passes": false`, run a builder session, capture an evaluator's verdict, and save any verdict whose first line isn't `PASS` to `NEXT_FINDINGS.md`. Every pass starts in a fresh context. The anthropics/cwc-long-running-agents README shows this as its example headless wrapper:

```bash
while grep -q '"passes": false' test-results.json; do
  claude -p "Read PROGRESS.md and build the next unfinished feature per CLAUDE.md."
  VERDICT=$(claude --agent evaluator -p "Review the most recent commit against its spec.")
  [ "$(echo "$VERDICT" | head -1)" = "PASS" ] || echo "$VERDICT" > NEXT_FINDINGS.md
done
```